Zero data retention (ZDR) does not cover Claude Managed Agents (beta). The single carve-out is self-hosted Managed Agents under Legacy ZDR, where self-hosted Managed Agents means that you run the entire service and not just the sandboxes. Sessions in Managed Agents are stateful resources, and a session's transcript remains in storage until you delete it.